Professor Adaeze Okafor supervises a housing clinic and starts each Monday wanting one picture of what is coming due across every student's cases. She does not want to open ten files to get it.

The /deadlines skill in the legal-clinic plugin (GitHub repository anthropics/claude-for-legal) answers this with its report mode. Because `--report` is the default, she can run the skill with no flag at all:

```
/deadlines
```

The skill reads the clinic's deadline ledger at `~/.claude/plugins/config/claude-for-legal/legal-clinic/deadlines.yaml` and builds a rollup across all cases. The top of the report gives three counts: active deadlines, overdue deadlines, and deadlines due this week, meaning the next 7 days. Those numbers tell her how heavy the week is before she reads any detail. Typing `/deadlines --report` produces the same thing.